**There's an MCP server on our internal network that I'd love our agent to use. Someone mentioned an "environment worker." How does that fit in?**

For Claude Managed Agents (beta) sessions that run in a self-hosted sandbox, the environment worker can serve custom tools from the sandbox. A custom tool is a user-defined tool that Claude requests but does not run itself. The tools the worker serves can include one that wraps an MCP server inside your network, which gives the agent access to that server as a custom tool. This option is tied to sessions in a self-hosted sandbox, so confirm that yours run in one. When naming the wrapper, avoid the `mcp__` prefix: a new custom tool name that starts with it returns a 400 error.